Priya runs paid ads on Facebook and Instagram for a small skincare brand. She spends her days jumping between screens to check accounts, launch campaigns and work out which videos are worth reusing, and she wants to do that work while chatting with Claude.

Lena, by Extuitive, is built for her kind of job. It is a plugin listed in the Claude marketplace at claude.com/marketplace/plugins/extuitive, where an "Add to Claude" button sits at the top of the page. Its listing describes Lena as "the AI connector for performance marketers and creative strategists running paid social on Meta (Facebook and Instagram)." Paid social means advertising bought on social platforms. According to the listing, Lena covers three jobs from one conversation: managing ad accounts, launching campaigns and understanding creative, meaning the images and videos used in ads.